An autonomous agent that visits websites, completes their lead-capture forms, measures the response time, rates the experience and produces a performance report was built by a go-to-market team member. "The Claude Code guide for startups," dated August 20, 2026, ties that project to a recurring process that gives prototypes a route onto the formal roadmap. The process is the quarterly review held at Clay.